An operations manager at a logistics firm searches for a switch that gives Claude more working memory per chat. No such switch exists: the context window, the amount of information Claude can work with in one conversation, has a fixed size for a plan and can't be increased. What her team can do is use the space better, which also stretches their usage limits. They can put material in projects, which load only relevant content. They can shorten project instructions and remove project files no longer in use. They can turn thinking off on models with a thinking toggle, or pick a lower effort level on always-thinking models such as Claude Opus 5.5 and Sonnet 5.5. Lower effort also suits routine tasks, and connected apps or web search can be left out when a conversation doesn't need them.